**A session field to drop when moving to your own gateway**

Session-creation code written for `anthropic`, `bedrock`, `vertex`, or `foundry` can use async tools on a self-hosted Claude Managed Agents server, since all four providers support them. If the server's provider becomes `gateway`, or if you are in AWS GovCloud, remove the async tools field from the request that creates the session. Its name is `async_tools`, or `asyncTools` in Java and PHP and `AsyncTools` in C# and Go.